To tell MultiVI where each input lives, the bio-research plugin's pipeline passes a `modalities` mapping when it registers the data: the RNA layer and the batch key point to the `"rna"` modality, and the ATAC layer points to `"atac"`. The data being registered is `md.MuData({"rna": adata_rna, "atac": adata_atac})`.

```python
scvi.model.MULTIVI.setup_mudata(
    mdata,
    rna_layer="counts",
    atac_layer="counts",
    batch_key=batch_key,
    modalities={"rna_layer": "rna", "batch_key": "rna", "atac_layer": "atac"}
)
```

Training follows with `model = scvi.model.MULTIVI(mdata, n_latent=n_latent)` and `model.train(max_epochs=max_epochs, early_stopping=True)`. These steps form the setup and training part of `analyze_multiome` in the scvi-tools skill's MultiVI reference.